**Clearing an enforcement action with an identity check**

An end user can sometimes clear an enforcement action, a limit that Anthropic has placed on the entity behind a user profile, by passing an identity check. Anthropic's beta User Profiles API signals this with the next-step value `verify`. Other values may be added later, so a caller that receives an unfamiliar one should treat it as `null`. The type that carries this next step is `BetaUserProfileEnforcementActionNextStep`.